Message threads, Anthropic's Messages API feature for sending only new messages each turn, was in public beta in four places as of its November 2, 2026 announcement. These were the native Claude Platform, Claude Platform on AWS, Claude in Microsoft Foundry, and Claude Models on Google Cloud (Anthropic managed).